Following her team's habit of naming deployments after products, an engineer at a meal-kit company called her Kubernetes install `recipes`. It links Claude to the recipe catalog. Now the commands she copies from Anthropic's setup instructions can't find the resources that they refer to.

The cause is the Helm release name. When a release of the Claude Enterprise MCP tunnel stack lacks `mcp-tunnel` in its name, the Deployment, Secret and Job names begin with `<release-name>-mcp-tunnel`. Hers therefore start with `recipes-mcp-tunnel`, which the documented commands don't match.

Keeping `mcp-tunnel` inside the release name avoids this. If another install already uses plain `mcp-tunnel`, she picks a name such as `mcp-tunnel-3`, because reusing a name can replace the running stack. She then uses that name in place of `mcp-tunnel` in each command for the new install.